**Port 443 and Claude Code Remote Control**

Outbound HTTPS to the Anthropic API on port 443 must be reachable for Remote Control to link a local Claude Code session with a phone or browser. A firewall or proxy that stops this request is one frequent reason the connection fails. Another is a problem earlier in setup, signaled by the extra line `Session creation failed — see debug log`; run `claude --remote-control --debug-file claude-debug.log` and look for `code-session` in the log to find that error. Both are common causes of "Remote credentials fetch failed".